When a breakpoint in the system prompt and a breakpoint in the conversation both stop matching at once, and neither part was edited, the change may lie earlier in the request. A Claude API prompt renders in the order `tools` -> `system` -> `messages`, and prompt caching invalidates everything after the first difference. The part that precedes both the system prompt and the messages is the tool list, so a modified `tools` value is enough to invalidate `cache_control` breakpoints in either place.